A FinOps analyst groups Cowork telemetry by labels attached to the export, and one week his grouping broke. He pulled the settings history to compare old and new labels, and both sides showed the same masked word.

In the Claude Compliance API activity `org_cowork_otlp_settings_updated`, those labels are the OpenTelemetry resource attributes, reported in `previous_otlp_resource_attributes` and `new_otlp_resource_attributes`. `<redacted>` means the attributes were set and their value is not recorded. An empty string means they were cleared.

```json
{
  "previous_otlp_resource_attributes": "<redacted>",
  "new_otlp_resource_attributes": "<redacted>"
}
```

Both fields can be `<redacted>` even though the attributes changed, so matching values do not rule out this update as the cause. `previous_otlp_resource_attributes` can also be `<unavailable>`, meaning that whether the attributes were set is not recorded. Null means the attributes were unset or not modified by that update.